**Which fields come back on a Claude Tag domain entry?**

*I'm writing a type definition for the response. What does a domain entry contain beyond what I sent?*

A domain entry (an allow or block rule in a Bundle) returned by the Claude Tag API keeps `match` and `action` and adds these fields:

- `type`: a string that is always `bundle_domain`.
- `id`: the entry's ID, a string that begins with `apr_`.
- `bundle_id`: the ID of the Bundle.
- `read_only`: a Boolean that is `true` for a read-only entry.
- `created_at` and `updated_at`: RFC 3339 timestamps for when the entry was added and last changed.

Inside `match`, responses also carry `condition`, a string that is `null` when there is none. The Claude Tag API is in beta and limited to Claude Enterprise organizations.